`deliverability-advisor`, part of the ActiveCampaign plugin for Claude, diagnoses and fixes email deliverability issues. The plugin's listing in the Claude marketplace says it is meant for cases in which the user mentions emails going to spam, high bounce rates, domain authentication (SPF/DKIM/DMARC), or sender reputation problems.